**Modern client with modern server in MCP `2026-07-28`**

A modern Model Context Protocol (MCP) client sends its protocol version, identity and capabilities as per-request `_meta`, the scheme used by revision `2026-07-28` and later. Paired with a modern server, it works. The client may call `server/discover` first but does not have to. When the server does not support the requested version, it returns `UnsupportedProtocolVersionError`, and the client retries with a version that both sides support.

```json
{
  "jsonrpc": "2.0",
  "id": 1,
  "error": {
    "code": -32022,
    "message": "Unsupported protocol version",
    "data": {
      "supported": ["2026-07-28", "2025-11-25"],
      "requested": "1900-01-01"
    }
  }
}
```